`client.files.delete()` in the Anthropic Python SDK removes a file from your workspace in the Claude Files API, the same operation as `DELETE /v1/files/{file_id}`.

```python
client.files.delete(file_id)
```

Without this call, a file stays until it reaches its `expires_at`, if it has one. Deletion is permanent. The file becomes inaccessible through the API shortly afterward, though it may persist in Messages API calls and associated tool uses that are already active. Anthropic's data retention policy governs how deleted files are removed.